**Changing what a Claude Tag Bundle allows or blocks**

An administrator may want an existing domain entry in a Claude Tag Bundle to select different requests, to give a different allow or block result, or both at once. The request selection lives in the `match` object and the result lives in the `action` object, and a single update can carry either one or the two together. In the Claude Tag API, a beta limited to Claude Enterprise organizations, that update goes to `POST /domains/{domain_id}` under the base URL `https://api.anthropic.com/v1/organizations/claude_tag/bundles/{bundle_id}`.